# Briefing: how Anthropic is responding to nonprofits' non-cost barriers

**Background.** In its October 26, 2026 announcement "Expanding Claude for Nonprofits," Anthropic reported that cost is only one barrier to AI adoption. Nonprofits had named two others: a lack of people with the skills to put AI to work, and a lack of tools built specifically for how nonprofits operate.

**Response to the skills gap.** Claude Corps is Anthropic's program placing 1,000 early-career fellows in at least 400 US nonprofits, where they build with Claude alongside staff. Hosts include food banks, art museums, and veteran support organizations. Anthropic said it was planning to extend the program through a partnership with Taproot, which would match nonprofits with experienced pro bono consultants for shorter, project-based work.

Anthropic also named partners that can support nonprofit adoption of Claude, including Accenture, Boston Consulting Group (BCG), The Bridgespan Group, Civis Analytics, Deloitte, fusionSpan, Idealist Consulting, Myridius, SapienAI, Slalom, v4c.ai, and Vera Solutions.

**Response to the tools gap.** The skills in the Claude for Nonprofits plugin were built with Anthropic's Design Partner Circle, a group of about 30 organizations. Members range from small teams serving one region of the United States to international organizations operating in dozens of countries. They work on education, economic mobility, health, humanitarian response, and more, and many are funders themselves. Fundraisers, operations leads, and chiefs of staff at many of these organizations tried early versions on real work and reported what wasn't working. Anthropic updated the skills based on what it heard.